**`deny` in a Claude Code mod's `tool.call` hook**

`deny` is the result field with which a `tool.call` hook in a Claude Code mod refuses a tool call. Combined with the filter `{ tool: 'Bash' }`, it blocks every call to the Bash tool, as this JavaScript shows:

```javascript
on('tool.call', { tool: 'Bash' }, async () => {
  return { deny: 'Bash is turned off in this project. Use the file tools.' }
})
```

The hook never calls `next`, the next handler in the chain, so the command is not executed. Claude reads the `deny` text.